A biostatistician has been handed a draft protocol and wants to confirm that surgeons on the study team can decode the analysis language. The draft was produced with the clinical-trial-protocol skill, part of Anthropic's anthropics/healthcare repository, which has Claude write an abbreviation list in Step 4.

For statistics and study design, the skill's example list contains:

- ANCOVA: Analysis of Covariance
- CI: Confidence Interval
- HR: Hazard Ratio
- ITT: Intent-to-Treat
- MMRM: Mixed Model for Repeated Measures
- OR: Odds Ratio
- PP: Per-Protocol
- PRO: Patient-Reported Outcome
- RCT: Randomized Controlled Trial
- SD: Standard Deviation
- SoA: Schedule of Activities

The entries are examples. Claude is told to generate a complete list specific to the protocol, covering all abbreviations that it uses. The skill also states that its generated protocols do not substitute for professional biostatistician review.